**I was told streaming makes Claude API responses come back much faster overall, so I promised my team a lower total time on our writing assistant. Did I oversell it?**

Somewhat. Streaming shortens the wait people feel more than it shortens the total time. Your writing assistant is still a good fit, because someone is watching the response arrive. Reword the promise around the felt wait, and confirm it with a measurement on your own workload before calling it a win, along with an eval showing that quality held. The test for streaming is whether anyone watches. For a caller nobody watches, such as a background process that only uses the finished response, streaming isn't a relevant latency change.